An ecologist wants to pull a decade of river-gauge readings from a regional water agency's website. The analysis runs in R on her department's server, and each download attempt stops with `SSL connect error`.

She is using Claude Science (in beta, on paid Claude plans) with that server connected as her own compute. When R on your own compute reports this error, the site may be using outdated encryption. The lasting fix belongs to the site's admin, who needs to update it. Until that happens, she can ask Claude to fetch the file with R's `curl` package, with two options set to `"DEFAULT"`:

```
Download the file with R's curl package, with ssl_cipher_list and ssl_ec_curves set to "DEFAULT".
```

Both options, `ssl_cipher_list` and `ssl_ec_curves`, take that same value.